`{"type": "adaptive"}` is the value of the `thinking` parameter that selects adaptive thinking in a Claude Messages API request. In this mode Claude determines two things on its own: when to think and how much to think. Thinking can help Claude with very hard tasks. The request body below turns adaptive thinking on for Claude Opus 4.8, a model that thinks only when the request sets `thinking`.

```json
{
  "model": "claude-opus-4-8",
  "max_tokens": 16000,
  "thinking": {"type": "adaptive"},
  "messages": [{"role": "user", "content": "Find the cause of this deadlock between two workers."}]
}
```